Midway through refactoring a mobile game's backend, an engineer pastes a log into Claude Code and gets a blocked-by-policy message. Every follow-up prompt is refused too, and she would like to keep the earlier part of the session.

Her studio is a Claude Enterprise organization using Inference hooks, which send each governed prompt, along with the whole conversation, to the company's AI security server for an allow or deny verdict. The log is still in the transcript, so it has to come out. In Claude Code the steps are:

1. Run `/rewind`.
2. Select the prompt that first brought the content in.
3. Choose **Restore conversation** if asked.
4. Edit or clear the prompt that comes back to the input field.

If the earlier conversation isn't worth keeping, running `/clear` starts over instead.